**400 on agent creation, Claude Managed Agents on Amazon Bedrock. Tool config copied from my Claude API agent, which has an entry for web fetch. Related?**

Very likely. The built-in web search and web fetch tools don't exist in Claude Managed Agents on Amazon Bedrock (beta), and any mention of either one in the agent toolset's `configs` (`Configs` in C# and Go) gets a 400 error. The agent toolset is the agent's set of built-in tools. The error happens whether the entry enables the tool or disables it, so remove the entry altogether.

If the agent needs to search the web, look at Amazon Bedrock AgentCore Gateway, which supplies agents' MCP tools. Those tools include AWS's Web Search Tool, described on AWS's "Add tools and skills" page.